**Q: Does Claude Code still need a separate Read before Edit if the file was already viewed with `grep`?**

Not when the command targeted a single file. Claude Code has a read-before-edit check for its Edit tool, and version 2.1.160 widened what satisfies it. Since that release, single-file `grep`, `egrep` and `fgrep` commands count toward the check, so Edit no longer requires a separate Read after a file has been viewed that way. The condition to keep in mind is "single-file": the 2.1.160 change covers those three commands when they are run against one file.